A developer has finished tuning a Claude-based meeting notes summarizer and is preparing the change for code review. Her first draft of the pull request description has forty pasted transcripts, and the result is buried beneath them.

A `/claude-api hillclimb` run, the loop that edits an app and rescores it on a fixed eval, ends with a short text report suited to this spot. It goes in the PR description if a PR is wanted, and in a markdown file otherwise.

The text report is a companion to `report.html` and does not replace it. It points there for transcripts (full viewer) or trace files (lite) and for per-case detail, without duplicating them inline. She deletes the pasted transcripts, adds a pointer to `report.html`, and keeps the essentials, such as the baseline-to-winner test delta, the per-round table and the changes currently applied.